**Escalation in the MCP project: the basic rule**

Escalation in the Model Context Protocol (MCP) project is reserved for three situations: a contributor is blocked, the decision has project-wide effect, or a documented project process requires it. Otherwise, decisions are made at the lowest level that owns the matter, and they are recorded in writing. Maintainers, WG Leads (working group leads) and IG Facilitators (interest group facilitators) handle the day-to-day decisions within their own scope.